`managed_agents/example_data/memory_distill/prompts/work_request.md` is a file in Anthropic's claude-cookbooks GitHub repository. It holds an example prompt template for memory distillation with Claude Managed Agents, Anthropic's hosted runtime for stateful, tool-using agents. The template asks an agent to "dream over" a list of transcript files and to distill what they show into a memory directory. Its opening line reads:

```
Dream over the transcript files listed below: distill what they show into the memory directory at {mem_dir}.
```

Here `{mem_dir}` is a placeholder for the location of that directory.